**Exercise: will Claude's web fetch tool fetch this URL?**

In the Claude Messages API, the web fetch tool retrieves webpages and PDFs under two kinds of rule. One concerns where the URL appeared, and breaking it gives `url_not_in_prior_context`. The other concerns the URL itself, and breaking it gives `url_not_allowed`. Predict each outcome.

1. A link appeared in an earlier web search result, with default settings.
2. A link has appeared nowhere in the conversation.
3. A user pastes a link, and the tool sets `"url_sources": {"user_input": {"type": "none"}}`.
4. A user pastes a link to a private address.
5. A client-side tool returns a link containing a password seen nowhere else.
6. As in case 5, but the password also appears in the system prompt.

**Answers**

1. Eligible. User messages, client-side tool results, and previous web search or web fetch results are the three allowed sources.
2. `url_not_in_prior_context`, a restriction that exists for security reasons.
3. `url_not_in_prior_context`, because the only source is excluded. The optional `url_sources` parameter has the keys `user_input`, `client_tool_results` and `server_tool_results`, each `{"type": "all"}` by default. Versions `web_fetch_20250910`, `web_fetch_20260209`, `web_fetch_20260309` and `web_fetch_20260318` accept it.
4. `url_not_allowed`. Private addresses and `robots.txt` are Anthropic-side restrictions. Domain filtering rules, including an organization's settings, produce the same code.
5. `url_not_allowed`. A credential seen only in a tool result does not count as provided. Including the URL in a user message resolves it.
6. Eligible under these rules. The tool result supplies the URL, and a credential is accepted when it appears in the system prompt or in user message text.